**`--force-recreate cma-server` after a memory edit**

```bash
docker compose up -d --force-recreate cma-server
```

This command recreates the server container of self-hosted Claude Managed Agents once its memory limit has been changed in `docker-compose.yml`. Run it only after sessions go idle and their sandboxes stop; otherwise sessions can be interrupted and unsaved memories lost. The terminal must have no `ANTHROPIC_`, `CMA_`, `SSL_CERT_`, or proxy variables set. Reuse the `COMPOSE_FILE` value or `-f` options that started the stack. Afterward, confirm that `docker compose ps cma-server` shows `healthy`.